**Our team is splitting prototypes across a few frontends, and I'm hunting for Zoom's Video SDK UI Toolkit samples on GitHub. I assumed the plain JavaScript one would have "vanilla" in its name, but I can't find it. Am I wrong about that?**

You are, since the Vanilla JS sample uses "javascript" in its name: it is `zoom/videosdk-zoom-ui-toolkit-javascript-sample`. The Video SDK UI Toolkit is Zoom's set of ready-to-use video chat components built on Zoom Video SDK, and the Zoom plugin for Claude in `anthropics/knowledge-work-plugins` lists four web sample repositories for it. The other three cover frameworks. For React, open `zoom/videosdk-zoom-ui-toolkit-react-sample`. Angular developers want `zoom/videosdk-zoom-ui-toolkit-angular-sample`, and the Vue.js sample is `zoom/videosdk-zoom-ui-toolkit-vuejs-sample`, spelled "vuejs" with no dot. All four names begin with `videosdk-zoom-ui-toolkit-` and end with `-sample`.